**Drafting compared with filing in the brief-section-drafter skill**

Anthropic's claude-for-legal repository includes a litigation-legal plugin whose brief-section-drafter skill separates two acts: writing a brief section and filing it with a court. The skill calls filing "the consequential act."

| | Drafting | Filing |
|---|---|---|
| Non-lawyer gate | Not required | Runs at this step, regardless of who triggers it |
| Status of the text | Labelled "Draft only — not a filing" | Becomes the record |
| Effect on the client | A draft awaiting attorney review | Binds the client on the arguments and facts asserted |
| Professional exposure | The drafting notes warn of it | Rule 11 / Rule 3.3 exposure, with a Rule 11 or equivalent certification attached to the signature |
| Who acts | Claude writes the first draft | The skill never files anything |

The gate depends on the user's configured role. Before a brief is filed, Claude is told to read `## Who's using this` in `~/.claude/plugins/config/claude-for-legal/litigation-legal/CLAUDE.md`. When the Role there is Non-lawyer, Claude delivers a warning about the legal consequences of filing and asks whether the user has reviewed the draft with an attorney. Only an explicit yes allows the draft to be treated as filing-ready.

The drafting notes, a preface written for the reviewing attorney, draw the same line. They say that filing the section initiates or participates in a proceeding, and that a licensed attorney reviews it, edits it and takes professional responsibility for it before it reaches the docket. The note ends with the instruction "Do not file unreviewed."